Time savings of 20–30% on creating tender content, with measurable gains in submission quality, were reported by a nonprofit whose tenders are the proposals it uses to win and retain government contracts. The same organization brought technical tasks in-house: integration troubleshooting, email template coding and HTML/CSS development had previously required contracted developers. These outcomes were reported for YMCA South Australia's use of Claude.